**`--session-args-file` and wrapper scripts on the self-hosted runner**

`--session-args-file` is one of three things that a wrapper script on a Claude Code self-hosted runner must pass on; the others are `--sdk-url` and `CLAUDE_CONFIG_DIR`. The requirement came with Claude Code 2.1.341 (December 9, 2026), which changed how sessions with very long tool lists start. The wrapper must also start version 2.1.341 or newer.